**Questions and answers on empty thinking text in the Anthropic PHP SDK**

*My script on Claude Opus 5.6 finds a thinking block, but `$block->thinking` is blank. Did the model skip its reasoning?*

No. Claude Opus 5.6 always thinks. The blank string comes from the display setting, which controls whether the reasoning text is returned. On Claude Fable 5/5.1/5.2, Mythos 5/5.1/5.2, Opus 4.7+ and Sonnet 5+, display defaults to omitted, and you have to opt in to see anything.

*How do I opt in?*

Add `'display' => 'summarized'` to the adaptive setting:

```php
use Anthropic\Messages\ThinkingBlock;

$message = $client->messages->create(
    model: 'claude-opus-5-6',
    maxTokens: 16000,
    thinking: ['type' => 'adaptive', 'display' => 'summarized'],
    messages: [['role' => 'user', 'content' => 'Is 391 a prime number?']],
);

foreach ($message->content as $block) {
    if ($block instanceof ThinkingBlock) {
        echo "Reasoning: {$block->thinking}\n";
    } elseif ($block->type === 'text') {
        echo "Result: {$block->text}\n";
    }
}
```

*What does "adaptive" mean here?*

In adaptive mode Claude judges for itself whether a request needs thought and how much to spend on it. It is the recommended extended thinking mode for Claude 4.6+ models: Fable and Mythos 5/5.1/5.2, Opus 4.6+ and Sonnet 4.6+.

*Why loop instead of reading the first element?*

Any `ThinkingBlock` objects come ahead of the `TextBlock` in `$message->content`, so the answer is not in first position when thinking occurred. Each block has to be checked for its kind before you read `->thinking` or `->text`.

*Must the check use `instanceof`?*

Comparing `$block->type === 'thinking'` detects the same blocks. The `instanceof` form has one extra benefit: it narrows the type for PHPStan, the static analyser.